**Create PR and Create draft PR**

**Create PR** is a button on the **Changes** card, in the panel beside the chat of a Claude Code cloud session. Clicking it makes Claude Code create a pull request with a generated title and description. **Create draft PR** is an option that appears when you right-click **Create PR**. Selecting it changes what the button does, so you then click the button to open the draft.